The FCC Daily Digest, DOL News Releases, NIST Cybersecurity and CISA Alerts/Advisories are four no-auth US federal primary entries in the reg-feed-watcher catalog of Anthropic's regulatory-legal plugin, verified as of May 2026. The FCC digest delivers orders and notices by RSS and email, and ECFS docket-specific feeds exist too. DOL's RSS at `https://www.dol.gov/rss/releases.xml` carries wage/hour, OSHA, OFCCP and EBSA press releases. NIST's RSS is at `https://www.nist.gov/news-events/cybersecurity/rss.xml`. CISA covers alerts and ICS advisories; its feed URL should be verified on the page, since it has multiple sub-feeds by content type.